Permission errors appear as soon as Kwame, a front-end engineer, runs his JavaScript test suite inside a sandbox. He uses Jest under Anthropic Sandbox Runtime (srt), the tool that confines a process's file and network access at the OS level. The cause is Watchman, which accesses files outside the sandbox boundaries, and those accesses trigger the errors. The srt README advises passing the `--no-watchman` flag to avoid these sandbox violations:

```bash
srt "jest --no-watchman"
```

With Watchman disabled, Jest runs with its built-in file watcher instead. Kwame keeps the whole command in quotation marks so that the flag travels with `jest` as part of the command that srt wraps.